**Q: I assumed the images for Claude Managed Agents sandboxes on Kubernetes omit CA roots only on the sandbox side, if at all. Is anything actually missing from the trust store?**

Yes, and it is not limited to one image. Both images used by the Kubernetes recipe for Claude Managed Agents self-hosted sandboxes ship a trust store (the set of root certificates that programs consult to verify TLS peers) without these four roots:

- emSign ECC Root CA - G3
- emSign Root CA - C1
- emSign ECC Root CA - C3
- AAA Certificate Services

This is a known gap of the recipe. A program in either image that reads the store cannot make a TLS connection to a service whose certificate chain ends only at one of the four.